**Can my web app open the Claude desktop app directly, the way some links launch other installed programs?**

Yes. Claude Desktop for macOS, Windows, and Linux responds to the `claude://` URL scheme, much as a browser responds to `https://`. A URL that begins with `claude://` is called a deep link, and you can place one on a website, call it from a script, or trigger it from another app. The link opens Claude Desktop and can jump straight to a chat, a Cowork session, or a Code session. For example, this link starts a new chat:

```
claude://claude.ai/new
```

The links `claude://cowork/new` and `claude://code/new` start a Claude Cowork session and a Claude Code session, respectively.